The DevRev plugin for Claude lists 14 tools on its Claude marketplace page. Ten of them concern issues (four tools), tickets (three) and enhancements (three). The remaining four fall outside those groups:

- `get_part`
- `hybrid_search`
- `get_org_user`
- `fetch_object_context`

Together the 14 tools are what the plugin lists for working with a DevRev workspace.